If Claude Code telemetry stays off after you changed a setting to `0` or `false`, the cause may be a variable that treats every non-empty value as an opt-out. That variable is `DISABLE_TELEMETRY`. While it holds any value at all, Claude Code keeps both telemetry and feature-flag fetching disabled. Unset it to restore telemetry. When the variable sits under the `env` key of a `settings.json` file, delete the entry and relaunch `claude`, because a removal doesn't reach a session that is already running.